Owen manages a team of web developers, and one of them wants to send an improvement to the PHP library that the team uses to reach the Claude API. Before approving, Owen asks what terms the donated code will fall under once it is part of the project.

The library is the Anthropic SDK for PHP, and the CONTRIBUTING.md file in anthropics/anthropic-sdk-php states the terms: "By contributing to this repository, you agree that your contributions are licensed under the Apache License, Version 2.0". The agreement comes from the act of contributing, and the guide refers readers to the repository's `LICENSE` file.

Owen can read `LICENSE` before deciding. If his developer contributes to anthropic-sdk-php, that contribution is licensed under Apache License, Version 2.0, the same license that the README gives for the project.